**How to Organize Scripts and Shared Code in a Claude Code Plugin**

These steps apply patterns from the plugin-structure skill, which belongs to the plugin-dev plugin in anthropics/claude-plugins-official.

1. **Choose a layout for `scripts/`.** If the plugin is simple and has 5-10 related scripts, such as `build.sh`, `test.py` and `validate.js`, leave them together in one flat directory. Once there are 10+ scripts with clear categories or reusable utilities, move them into purpose folders such as `build/`, `test/`, `deploy/` and `utils/`.

2. **Consider sorting by language instead.** The skill recommends language-based organization for multi-language scripts, different runtime requirements and language-specific dependencies. Under `scripts/`, shell files go in `bash/`, files like `analyze.py` go in `python/`, and files like `bundle.js` go in `javascript/`.

3. **Group hook scripts by function.** Hooks are what Claude Code calls when an event occurs. When a plugin has many hook scripts, clear functional boundaries and specialized teams, keep one `hooks.json` and divide `hooks/scripts/` into subdirectories such as `security/`, `quality/` and `workflow/`. The skill calls this purpose-based organization.

4. **Move common code into `lib/`.** In the shared resources pattern, a `lib/` directory at the plugin root holds code that commands, agents and hook scripts all use. For example, `commands/test.md`, `agents/tester.md` and `hooks/scripts/pre-test.sh` can each rely on `lib/test-utils.sh`. A bash script loads the file through `${CLAUDE_PLUGIN_ROOT}`, the variable for portable path references:

```bash
#!/bin/bash
source "${CLAUDE_PLUGIN_ROOT}/lib/test-utils.sh"
run_tests
```

The skill names three benefits of sharing code this way: code reuse, consistent behavior and easier maintenance.